**Descriptions of `route_to_supervisor` and `refer_to_siu`**

`route_to_supervisor` and `refer_to_siu` are the two escalation tools of the claims agent in the Claude Cookbook's Cost Optimization guide, and each `description` states when the tool applies. The first covers a fraud-indicator score in the 3-5 band or a payment above the adjuster's authority. The second files a referral to SIU, the fraud unit, for a score of 6 or higher or any mandatory trigger in Section 5.2 of the underwriting manual.

```
route_to_supervisor: Send the claim up for the supervisor review or higher-authority approval the manual requires (fraud-indicator score in the 3-5 band; payment above your authority).

refer_to_siu: File the mandatory referral to the fraud unit (SIU, form SIU-REF-1) when the manual requires it: fraud-indicator score of 6 or higher, or any Section 5.2 mandatory trigger.
```